Append a new copy and never touch the old ones: this rule lets an agent repeat a reminder through a Claude Messages API tool loop without the reminder piling up. The model is given only the copies positioned after the last user message, and each fresh copy goes right behind the latest `tool_result` message. One model needs a lighter touch, since Claude Sonnet 5.5 might ignore a reminder seen after every tool result and should get it less often. The mechanism is the turn-scoped system message (`clear_at: "next_user_message"`), a beta requiring the `mid-conversation-system-clear-at-2026-08-21` header, and per-turn reminders are its main use.